**Recipe: a terminal script that labels Claude's reasoning summary apart from its answer**

*Result.* A Python script that streams a Claude Opus 5.6 response and tags each piece as summary or answer.

*Ingredients.* The Anthropic Python SDK, the model `claude-opus-5-6`, and one `thinking` parameter with two keys. `"type": "adaptive"` chooses adaptive thinking, in which Claude determines whether to think. `"display": "summarized"` asks for a summary of the reasoning. The second key matters because many models leave the summary out unless asked; `"omitted"` is the default display on Claude 4.7 and later models and on Claude Mythos Preview.

```python
import anthropic

client = anthropic.Anthropic()

with client.messages.stream(
    model="claude-opus-5-6",
    max_tokens=20000,
    thinking={"type": "adaptive", "display": "summarized"},
    messages=[
        {
            "role": "user",
            "content": "Plan a no-downtime move of a 2 TB orders table.",
        }
    ],
) as stream:
    for event in stream:
        if event.type == "content_block_delta":
            delta = event.delta
            match delta.type:
                case "thinking_delta":
                    if delta.thinking:
                        print("[summary]", delta.thinking, flush=True)
                case "text_delta":
                    print("[answer]", delta.text, flush=True)
```

*Why this loop.* The stream object can be consumed as `stream.text_stream`, which hands over the response text, or iterated directly for events. Labels require events: within each `content_block_delta`, a `thinking_delta` keeps its words in `delta.thinking` and a `text_delta` keeps them in `delta.text`.

*Why the `if delta.thinking` check.* Claude Opus 5.6 and Claude Sonnet 5.6 deliver the summary once the reasoning has finished, not while it is under way. The terminal therefore waits before the summary shows up, and whatever `thinking_delta` events arrive in that interval contain an empty string. The check keeps the script from printing bare `[summary]` labels during the wait.